A consultant about to press the first button in a sample app wants to know what it will create. In Act 1 of Anthropic's Research Desk workshop for Claude Managed Agents (anthropics/cwc-workshops), called "Say hello" and set at 15 minutes, she opens the Setup tab, confirms that the credential and EDGAR identity show as present, and clicks "Create your agent". Two things result. One is an Environment, a managed cloud container template with `edgartools` preinstalled and networking limited to SEC and package hosts. The other is the head of research, an Agent that at this point is nothing but a system prompt, `prompts/head_hello_system.md`. She can open it in the Console. That same agent id is the one she keeps upgrading for the rest of the workshop.